**Weighing Claude sign-in for a production launch**

Before a team ships a Claude sign-in option to real customers, it should account for two cautions: the feature might not suit production use, and its endpoints, parameters, and behavior can shift without staying as first built. Both follow from its status. Signing in with Claude is prerelease software that Anthropic classifies as a Beta Service, governed by the Service Specific Terms and by the team's agreement with Anthropic, such as the Commercial Terms of Service.